The `wait` tool is one option among several while an async tool call is in progress on the Claude Messages API. An async call is a custom tool call that your application answered with `status: "running"` and will finish later. On Claude Opus 4.8 and newer models, Claude uses `wait` when it has nothing left to do or say. If it has a report to give or a user question to answer, it may write that text and end its turn. Your loop has to keep going in that case and send the result in a new `user` message once it's ready.